The Join Meeting Pattern is an example for the Electron Meeting SDK in the partner-built Zoom plugin, which lives in Anthropic's knowledge-work-plugins GitHub repository. It lays out five steps for joining a Zoom meeting. First, collect the meeting number, the display name and the passcode/credential strategy. Second, ensure that SDK auth (SDK authentication) has completed. Third, call the join/start meeting API via the meeting service. Fourth, wait for in-meeting callbacks. Fifth, initialize the required controllers, drawn from audio, video, chat, share and participants.